`cocounsel-legal:deep-research`, the CoCounsel Legal plugin's Westlaw Deep Research skill, names other Westlaw tools for three requests it is not meant to serve. For obtaining an exhaustive list of results, it suggests Boolean search or Precision Research on Westlaw. For an exhaustive review of fact patterns, such as "Find all cases discussing...", it suggests Precision Research on Westlaw. For identifying potential causes of action, it suggests Claims Explorer on Westlaw.